A furniture maker's planning app builds its dropdown of product lines from whatever labels appear in the Claude cost data. One morning the list offers an entry beginning with `anthropic:unknown`, which nobody at the company created.

The app reads a Usage and Cost Analytics API report grouped by `tags.claude_apps`, the grouping that counts tags on chats and on Claude Code and Cowork sessions together with claude.ai project tags. In such a report, a value that starts with `anthropic:unknown` is not one of the tag's own values. The developer tests for that prefix and keeps matching values out of the product line list.

She also reviews the considerations for a report by project tag, because they apply to reports with chat and session tags too. The feature is in beta for eligible Claude Enterprise organizations.